**The Read-only label in claude.ai for Claude Tag domain entries**

The **Read-only** label that claude.ai puts on a Claude Tag domain entry describes the entry's allowed methods. It says nothing about whether code can modify the entry. That question is answered by the `read_only` field in the Claude Tag API, where `true` means updates and deletes are refused. The field is unrelated to the label, and equally unrelated to Claude Tag read-only mode. The API is a beta for Claude Enterprise organizations only.